A sales enablement lead has time to link only a few of his team's tools this week and wants to know which task draws on which tool. The README for Anthropic's sales plugin in the knowledge-work-plugins repository maps it out for connected tools.

Call summaries use the call recorder, email, CRM and chat. Pipeline review, forecasts and CRM updates use the CRM, the system that holds customer and deal records. Account research uses data enrichment (company and contact data) and the CRM. Call prep uses the calendar, CRM, email and call recorder. Outreach drafts use email, the CRM and sales engagement tools. Booking meetings uses the calendar and CRM.

The CRM appears in every one of these tasks, which he can weigh when choosing what to link first.